People pick up Claude more quickly when they have installed a plugin (a bundle of skills and connectors) and tried its skills near the start. Two admin actions follow from this. The plugins that matter to each team need to be ready by the time the pilot ends, and the launch messages need to explain how to use them. In Anthropic's guidance on rolling out Claude, this effort is the plugin activation push.